A freelance developer has installed the partner-built Zoom plugin from anthropics/knowledge-work-plugins and sees slash workflows such as `/start`, `/build-zoom-meeting-app` and `/debug-zoom`. She is building for the Mac and wonders why the Mac-specific material is not offered as something she calls directly.

The answer is in the frontmatter, the settings block at the top of the `zoom-meeting-sdk-macos` skill file. The skill is marked `user-invocable: false`, and it lists trigger phrases:

```yaml
user-invocable: false
triggers:
  - "meeting sdk macos"
  - "zoom macos sdk"
  - "mac sdk meeting"
  - "mac custom ui"
  - "mac default ui"
  - "join meeting mac"
  - "start meeting mac"
```

These seven phrases name the platform, the two interface styles, and the two meeting actions of joining and starting. Her task of giving a Mac app its own meeting interface corresponds to "mac custom ui".